**Timeline: StudyFetch's Use of Claude Models**

Anthropic's case study on StudyFetch, an education company whose AI tutor is called Spark.E, describes the following stages without giving calendar dates.

**At the start.** StudyFetch chose to build its platform with Claude from the beginning. The decision rested on Claude's natural communication style and its capacity for large amounts of educational content. CEO and co-founder Esan Durrani said Claude "sounded much more human than other AI models," in a remark that does not name a model version. The quality mattered because Spark.E has to come across as friendly and natural, "not like a robot."

**Upgrade to Claude 3 Haiku.** After moving to this model, the team saw a significant increase in user satisfaction ratings.

**Testing Claude 3.5 Sonnet.** The improvements with this model were described as even more dramatic. "When we tested Claude 3.5 Sonnet, it was immediately clear—this was the most accurate model we'd ever seen," said Durrani.

**With each release.** StudyFetch put new Claude releases and features into its product typically within 48 hours of release. The case study credits this pace with helping the company maintain its competitive edge in AI-powered education.

**When the case study was written.** An educator platform was still upcoming, and tens of thousands of teachers were on its waitlist. The case study links that interest to StudyFetch's enterprise focus: the company offers academic institutions enterprise-grade security and compliance, with private cloud servers for each institution.